You turn on debug logging in the Anthropic TypeScript SDK, run the program under Bun or Node.js, and find headers and a request body in the output, except that `messages` reads `[Array]`.

```typescript
const client = new Anthropic({
  logLevel: "debug"
});
```

The abbreviation comes from the runtime, as both Node.js and Bun shorten nested values when printing. It shows up here because the client has no custom logger, so the SDK is writing to its default, `globalThis.console`.